To check whether an agent reached the expected answer, how long it took and how it used its tools, a developer can read the per-task entries that the Claude Cookbook's "Tool evaluation" recipe (September 10, 2025) prints in its evaluation report. The quadratic equation entry in the sample report shows the layout: the Prompt, a Ground Truth Response of `2`, an Actual Response of `2`, Correct marked ✅, a Duration of 16.37s, and Tool Calls. The agent's own Summary and Feedback close the entry.